Resistance to jailbreaking, that is, to attempts to push a model past its safeguards, is the capability that Anthropic singled out when it linked its commitment to trust and safety to its work with Amazon. Anthropic described its jailbreaking resistance as advanced and counted it among what it calls its best-in-class capabilities. The Amazon product able to take advantage of these capabilities, Anthropic said, is Alexa+.